**Skills versus subagents in Claude Code**

Skills in Claude Code suit reusable prompts or workflows that should run in the main conversation's context. A subagent works differently: it runs in an isolated context window of its own and returns a summary. When the thing you want to reuse belongs in the main conversation and not in isolation, consider a Skill instead of a subagent.